**Environment keys passed to `cma-server-admin`**

The `cma-server-admin` command of self-hosted Claude Managed Agents could expose a secret in earlier releases: if you gave it an environment key in place of an ID, the key might be in the server log. A secret exposed this way stays valid until you replace it. Search your logs for environment keys, which look like `sk-ant-oat01-...`, and replace each one that you find. This cleanup can happen before you upgrade.